Dozens of medical events arrive from trial sites, and a newly hired safety associate at the sponsoring company must learn which of them the company has to flag as possibly caused by its drug.

Two sentences from 21 CFR 312.32(c)(1), quoted in the FDA clinical protocol template in Anthropic's clinical-trial-protocol skill, set the test. The first reads: "The sponsor must report any suspected adverse reaction that is both serious and unexpected." The second limits the category: the sponsor must report an adverse event as a suspected adverse reaction only if there is evidence to suggest a causal relationship between the drug and the event. The template treats an event as unexpected if, for example, it is not listed in the investigator brochure, or not at the observed specificity or severity. The associate checks each event for evidence of causation, for seriousness and for unexpectedness.